**Looking before changing: the read calls of the Admin API**

An administrator who is new to an Anthropic organization usually wants a picture of it first. The Admin API, which manages the organization and sends no messages, supplies that picture through a few read calls. In the Python SDK (releases from August 26, 2026 on) they sit under `client.beta.organization`, and the default client picks up an Admin API key from `ANTHROPIC_API_KEY`.

```python
org = client.beta.organization.retrieve()

for user in client.beta.organization.users.list(limit=10):
    print(f"{user.id}: {user.email} ({user.role})")

client.beta.organization.rate_limits.list(model="claude-opus-5-6")
client.beta.organization.workspaces.rate_limits.list("wrkspc_...")
```

The first line returns organization info.

The loop prints members, each with an `id`, an `email` and a `role`. In an organization of 35 people it prints 35 lines. The argument `limit=10` sets how many members arrive per page, and the iterator requests further pages until none remain.

The last two lines are the rate limit reports. The first hangs directly off the organization accessor and is filtered here to `claude-opus-5-6`. The second covers a single workspace, named by its ID. The filters `model` and `group_type` are optional. Both reports support pagination, so treat them as paged lists.

Identifiers seen along the way carry a prefix that tells their kind. A `wrkspc_...` value is a workspace, as in the report above. A `user_...` value is a member and is what `users.remove("user_...")` expects. An `apikey_...` value is an API key and opens a call such as `api_keys.update("apikey_...", ...)`.

Other SDK languages give these operations the same shape, with their own spelling.